**Why a flagged message may not match what you sent**

Compare a Safety Case's flagged message with your own record of it, and you may find a URL reduced to its host, a redacted MCP server token, no thinking blocks, or a placeholder or resized images where an image or document used to be. These differences come from changes that Anthropic makes to the content. In the beta Safety Cases API, part of Anthropic's Compliance API, they show up in the `details.content` field of a message read, so that field shouldn't be treated as a verbatim record.